**Worked Example: Tracing an Underused Commitment with Archera in Claude**

Suppose an engineer manages cloud commitments, such as Reserved Instances and Savings Plans, and has added the Archera connector to Claude. She suspects that one commitment is not being fully used, and she investigates through three plain-language requests.

Her first request is, "Which of our commitments are underutilized?" The Archera connector supports inspection of individual commitments, showing which are active, expiring or underutilized. She can follow up on one of them to see its daily utilization and the resources it covers. The connector's commitment tools are `commitments`, `commitments_summary`, `commitments_metrics`, `commitment_details`, `commitment_attributes`, `commitment_comparison` and `commitment_types`.

Next she turns to money and asks, "Show our daily savings and costs for last quarter." The connector covers daily savings, costs, premiums, rebates and total cloud spend over any range she picks, and it gives access to invoices and allocation/showback reports. A tool named `cost_explorer` is among those listed.

Her third request concerns alternatives: "Compare commitment offers for this SKU at the quantity we run." A SKU here is an entry in the purchasable catalog. The connector can search both that catalog and her live resource inventory, and it compares offers for a given SKU and quantity. The catalog tools are `catalog_sku_attributes`, `catalog_sku_details` and `catalog_sku_offer_comparison`.

If she goes on to consider an exchange, the connector's tool list also includes `apply_exchange_recommendations`.